A home-made HTTP wrapper at a furniture marketplace puts every Claude credential into `x-api-key`. Its author now wants to reuse it with a token from an admin sign-in, to manage federation rules for the organization.

The wrapper needs one change. Claude Platform's Admin API, which manages an organization programmatically, accepts an access token that has the `org:admin` scope, and that token travels in the `authorization: Bearer` header. Keys are more flexible: a Console Admin API key, a personal key, or a service account key can use either `x-api-key` or `authorization: Bearer`.

Her role matters too, because a user must have the admin role to obtain an `org:admin` token. A key is no substitute for this job, since the federation-rule endpoints accept only that token. With the Anthropic SDK's default client, she could instead place the token in `ANTHROPIC_AUTH_TOKEN` and leave `ANTHROPIC_API_KEY` unset.